The 1Password connector is a listing in the Claude marketplace that links the 1Password password manager to Claude Duet. Its purpose is to let a user hand off tasks that need a login without sharing their passwords. The listing carries the tagline "Sign in to sites with your saved logins". For now the connector is available only in Claude Duet.